**Incident review: a Claude response cut short with no error in the logs**

*Summary.* A tutoring app built on the Messages API with the Anthropic Python SDK and `claude-opus-5-6` left a student with half an answer. The student's follow-up messages were then refused as well. Monitoring raised no alert.

*Cause of the cut-off.* Safety classifiers check each response as it streams, and they stopped this one for a possible policy violation. The stream ended as a streaming refusal after some text had reached the screen.

*Why monitoring stayed quiet.* Our alerts watched for error events. A streaming refusal sends none: the stream closes normally, and the stop reason arrives only at the end. The API also can't retract events that were already delivered, so the fragment stayed visible.

*Why the follow-ups failed.* We kept the declined turn in the history. As long as it is there, later requests to the same model continue to get refusals.

*Fix.* The handler now reads the final message and branches on its stop reason. Here `client` is an `anthropic.Anthropic()` instance, and the last item of `messages` is the student's turn.

```python
with client.messages.stream(
    model="claude-opus-5-6",
    max_tokens=1024,
    messages=messages,
) as stream:
    for text in stream.text_stream:
        print(text, end="", flush=True)
    response = stream.get_final_message()

if response.stop_reason == "refusal":
    messages.pop()
    print("\n[This response was stopped. Try rephrasing your message.]")
else:
    messages.append({"role": "assistant", "content": response.content})
```

`messages.pop()` removes the declined turn, and only a response that was not refused joins the history. In the app's interface, the notice replaces the partial text, which is discarded.